Deciding in advance what result would end work on a lever makes a non-win easy to call. In one measured search for lower cost on a Claude app, the optimizer missed slightly in round 2, with both configuration cells just under its intervals. It said so, re-centered, and registered a condition for round 3 that then exposed the prompt lever as giving no gain. A condition of that kind, "if X happens, the lever is dead", is a named falsifier.